**I've got the session's file list from Claude Managed Agents. What should the Python loop body do for each entry?**

Filter, download, then write. Iterate over `files.data` and skip entries whose `downloadable` is false, because a session-scoped list includes your mounted input files alongside the agent's output. Download the rest by ID and save each with `write_to_file`:

```python
import os

out_dir = os.path.join("session_files", session.id)
os.makedirs(out_dir, exist_ok=True)

files = client.beta.files.list(
    scope_id=session.id,
    betas=["managed-agents-2026-04-01"],
)
for f in files.data:
    if not f.downloadable:
        continue
    file_content = client.beta.files.download(f.id)
    out_path = os.path.join(out_dir, f.id)
    file_content.write_to_file(out_path)
```

Notice that `out_path` comes from `f.id`. The `f.filename` value is untrusted and should not be used as a path. These calls are beta, as the namespace and the `betas` argument show.